**Q: If I turn off user-created skills in Claude Desktop on 3P, that removes every skill from people's machines, correct?**

No, its reach is narrower. In Claude Desktop on 3P (third-party mode), the boolean `skillCreationEnabled`, available since version 1.25927.0, controls whether users can create and upload their own skills and whether Claude can save skills.

Several things lie outside it. Skill files added outside the app are not blocked, and skills already on the device stay usable. Plugins from your organization are not affected, and neither are bundled skills. If you also want the bundled skills off, set the separate `disableBundledSkills` key, which disables Claude Code's bundled skills and workflows such as deep-research.